Anyone maintaining a project written for the Claude Code SDK should expect breaking changes when migrating, and Anthropic publishes a migration guide that covers them. The product also goes by a different name now: what was the Claude Code SDK has become the Claude Agent SDK, whose TypeScript edition is the npm package `@anthropic-ai/claude-agent-sdk`.